Waiting in a packed train station café, a travel nurse is talking with Claude on her phone about a study schedule, and Claude is struggling to tell her voice from the chatter at nearby tables. Cupping her hand around the phone isn't solving it.

She is in hands-free mode, the default in Claude's voice mode, where Claude listens continuously and which works best in quiet surroundings. The fix is to switch to push-to-talk mode. In this mode, she holds a button while speaking and releases it when she's done.

Because she controls when Claude listens, push-to-talk is more reliable in challenging places such as busy streets, crowded rooms, or anywhere other people are talking nearby. It is also the mode to choose whenever Claude has trouble distinguishing her voice from background sounds.